**Surely every customer should bring their own bucket and key for Enterprise Frontier Safeguards? That seems like the default.**

Anthropic recommends the opposite. When you serve Claude to customers with Enterprise Frontier Safeguards (EFS), which is in beta for customer traffic, you should hold the key and bucket yourself unless a particular customer needs their own. The bucket receives Sealed Safety Data, meaning encrypted copies of prompts and responses, and the key is an optional customer-managed key that encrypts a workspace's data.

Two other things follow from the choice. It sets whom a failure of the key or bucket affects. It also sets whether a customer might see parts of your prompts. Weigh both before you agree to let a customer hold the bucket and key.